Overnight, an agent reconciled a bakery chain's supplier invoices, and in the morning the accountant asks what it did and in what order. The developer's code wasn't listening during the run. Opening a live stream now won't help, because a stream in Claude Managed Agents (beta) delivers only the events emitted after it opens.

What fits is the session's event history. Managed Agents communicates through events, which are the messages you send to the agent and the updates the session sends back. The Python SDK retrieves the full history with `client.beta.sessions.events.list`:

```python
events = client.beta.sessions.events.list(session.id)
for event in events.data:
    print(f"[{event.type}] {event.processed_at}")
```

The events arrive in `events.data`. Each one carries fields such as `type`, which names the kind of event, and `processed_at`, so this loop prints one line per event for the accountant's review.